**Top-level fields of the transparency log `/keys` response**

`GET /v1/compliance/transparency_log/keys`, a Compliance API endpoint of the beta Access Transparency transparency log, answers with three top-level fields. `type` is always `transparency_log_keys`. `origin` is the origin line that the log's checkpoints carry, and it is informational only. `log_keys` is an array with at least one entry, since it is never empty. ECDSA keys open the array and keys of other algorithms follow. Inside each algorithm's group, the key that signs new checkpoints is first, and the remaining keys run from newest to oldest.